A workload that uses Idira Secrets Manager (Idira was previously CyberArk) can receive a short-lived JSON Web Token containing its SPIFFE ID. That token is called a JWT-SVID, where SVID stands for SPIFFE Verifiable Identity Document. The component that hands out both the ID and the token is Secure Workload Access, abbreviated SWA, which is how Secrets Manager implements SPIFFE. Claude Platform can federate these identities to the Claude API.